**Works on my Linux VM, misses everything on the Mac mini with a Retina monitor. Same code. What changed?**

The device pixel ratio. A macOS Retina display captures at a ratio of 2, so the screenshot has twice the resolution of the logical screen coordinates. Claude's computer use tool answers in the pixel space of the screenshot you sent, which puts its coordinates at double the logical position.

Pick one of two fixes:

- Downscale each screenshot by 2x before sending it, so that image pixels line up with logical coordinates.
- Send the capture as it is, and halve the coordinates Claude returns before you click. For example, (900, 500) becomes (450, 250).

With the second fix, the full-resolution capture still has to fit your model's image size limits.